**Got an item with `type: "memory_prefix"` and no `id` from List Memories. What is it?**

It's a directory marker, with the type name `BetaManagedAgentsMemoryPrefix`. The Claude API's beta List Memories endpoint (`GET /v1/memory_stores/{memory_store_id}/memories`) returns it in place of the memories that lie below the `depth` you requested. With `depth=1`, for example, deeper memories are rolled up like this:

```json
{
  "type": "memory_prefix",
  "path": "/projects/foo/"
}
```

The marker stands for one or more memories whose paths start with its `path`. It isn't a stored object in the memory store, and it has no ID, so the missing `id` is expected. Each marker still counts toward the page `limit`, just as a `memory` item does.